Gamma, today an AI-powered presentation platform, was founded in 2020 to help invent a new way for people to share ideas. Its co-founders were Jon Noronha, Grant Lee and James Fox. They initially focused on improving the traditional presentation format, which, in the words of Anthropic's customer story on Gamma, "hadn't changed much since PowerPoint introduced the concept of 16x9 slides in the 1980s." The story describes these early explorations as fruitful but says they didn't feel compelling enough.